**The token ran out of time before the resume**

An app stores a resumption token, waits, and sends it after it has expired. That turn can't be resumed with that token, so the app has to continue it without one. The same holds when the Claude API can't use the token. A request made outside the token's scope is the one recoverable case, because it can be resent from within the scope. In the Resumable Messages beta, all three situations produce the same 400 `invalid_request_error` code, `resumption_token_unusable`.